**How many Claude APIs have OpenTelemetry support, and how widely?**

*Just starting out with Claude Platform and there seem to be lots of APIs. Which ones can I actually trace, and is it the same everywhere?*

Two APIs have OpenTelemetry support listed, and their reach differs. OpenTelemetry is a vendor-neutral standard in which a trace records one request through your system and each span records one step.

The Messages API has it on seven platforms: the Claude API, Claude Platform on AWS, Amazon Bedrock, Amazon Bedrock (bedrock-runtime), both Claude Models on Google Cloud offerings (Anthropic managed and Google managed), and Microsoft Foundry.

Managed Agents has it on three: the Claude API, Claude Platform on AWS and Claude Models on Google Cloud (Anthropic managed). Wherever either API is listed, all models are covered.